**A flaky test on event order**

The test suite for a farm-irrigation planner asserts that when its agent seeks a second opinion, five events arrive in a fixed sequence. The test fails now and then with nothing changed.

In Claude Managed Agents (beta), a consultation with the advisor, a model the primary thread consults mid-turn, typically emits:

1. `session.thread_created`
2. `session.thread_status_running`
3. `agent.thread_message_received` (the advice)
4. `session.thread_status_idle` (`stop_reason: end_turn`)
5. `session.thread_status_terminated`

That order is typical, not promised. The advice isn't guaranteed to arrive before the advisor thread's idle and terminated events, so neither one signals that delivery has happened. The test should wait for `agent.thread_message_received` with `from_agent_name` equal to `anthropic.advisor`, wherever it lands relative to events 4 and 5. A failed consultation is a separate case, in which the agent continues after a generic notice. Amazon Bedrock offers no advisor models.